**The `freeform/` breakout**

`freeform/` is the blank canvas among the breakouts in Anthropic's Agent SDK workshop (`anthropics/agent-sdk-workshop`). Breakouts are exercises in which you build an agent by combining pre-built components, namely tools and sub-agents, and `freeform/` gives you the full component library to choose from. It is meant for participants who already have their own use case in mind.